A homework helper treats one `true` from the Claude Models API as permission to attach every server tool it knows about. The value it reads, `server_tools.supported`, promises less than that. The `server_tools` capability covers two tools only, web search and code execution, and says nothing about others such as web fetch. `server_tools.supported` is `true` when the model accepts at least one of the two.

To decide tool by tool, the helper should read `server_tools.web_search.supported` and `server_tools.code_execution.supported`. Each is `true` when the model accepts at least one version of that tool, which may not be the version the app sends.

Organization settings are a separate matter. A request using a supported tool can still fail because of them, for example when an administrator has disabled web search.